**Questions and answers: auditing a Claude-compiled content policy**

These answers describe the Python pipeline in the Claude Cookbook guide "Content policy enforcement with Claude" (August 13, 2026), where Claude compiles policy prose into JSON rules. Its data is synthetic.

**How can a reviewer tell whether compilation skipped a clause?**
By comparing against a hand-written "golden" ruleset. Collect the `policy_ref` values of each into sets, `g_refs` for golden and `c_refs` for compiled. Then `g_refs - c_refs` gives the missing clauses and `c_refs - g_refs` the extra ones. Both were empty in the guide's run. The notebook continues with the golden ruleset for reproducible results, and the compiled one can be swapped in.

**What does Claude see when it writes an invalid rule?**
The validator's own messages, unchanged. Each gives a location and the valid options, such as `bad2.when: 'liquor' not in enum for 'ad_category': [...]` or `bad1.when: unknown field 'creative_has_disclamer' (available: [...])`.

**Is it an error when one sentence produces two rules?**
No. A sentence that flags sign-up bonuses over $1000 in general but blocks them in New Jersey contains two requirements. The prompt of the single-rule compiler tells it not to collapse or drop any part.

**What evidence comes with a verdict?**
Calling `.explain()` on the evaluation result reports the decision, the policy clause behind every rule that fired, expected versus actual values for each assertion, and the rules that were out of scope:

```python
context = {"country": "US", "state": "NJ", "channel": "display", "advertiser_tier": "managed"}
print(evaluate(active["rules"], fields, context).explain())
```

Here `active` is the ruleset in use, `fields` holds the values extracted from the content, and `context` describes the placement.